The Etherscan connector for Claude returns results that keep four kinds of value exact: addresses, hashes, amounts and timestamps. Its marketplace listing gives the reason, which is that users can then verify those values on Etherscan, the block explorer behind the connector. The results concern public blockchain data drawn from 60+ EVM chains through the Etherscan API V2.